**A quarterly model review for teams on Claude in Microsoft Foundry**

Deployments in Microsoft Foundry are worth rechecking on a schedule. This routine covers four questions.

**Is anything near the end of its life?** Anthropic's Model deprecations page explains terms such as Deprecated and Retired, and its dates are valid for Foundry. Look at Deprecation history as well, because it gives the date wherever Foundry has its own for a model. Claude Opus 4.5 is marked deprecated.

**Is a context limit holding us back?** Claude Opus 4.5 and Claude Haiku 4.5 have a 200k-token context window on Foundry. Every other available model has 1M tokens.

**Where can the replacement run?** Five Opus and Sonnet models lack an Azure-hosted version: Claude Opus 5.6, Opus 4.7, Opus 4.6, Opus 4.5, and Sonnet 4.6. They deploy only as Hosted on Anthropic. A team that wants an Opus model Hosted on Azure picks Claude Opus 5.5, Opus 5, or Opus 4.8.

**Does the replacement change retention?** Claude Opus 5.6 is a Covered Model, a category that requires 30-day data retention unless you qualify to use it with zero data retention. The account team is the place to ask about qualifying. Legacy zero data retention (Legacy ZDR) is an arrangement granted on request to eligible customers, subject to Anthropic's approval.

Once the target is an Opus model, Claude Code can handle the code changes:

```text
/claude-api migrate this project to the latest Claude Opus model
```

Create the new deployment in the Foundry portal before sending traffic to it.